**Q: A colleague told me the Zoom Contact Center SDK on iOS only does chat and video. I haven't used it yet. Is that the full list of channels?**

No, there are four channel types. The iOS lifecycle reference in the Zoom plugin's contact-center skill, part of Anthropic's knowledge-work-plugins repository, lists these:

- `.chat`
- `.video`
- `.ZVA`
- `.scheduledCallback`

The choice comes at the very start of service initialization. You first build a `ZoomCCItem`, the object later passed into service setup, and then select one of those four channel types for it. That selection affects the next step as well, because the item gets either an `entryId` or an `apiKey` depending on which channel you picked.